# Worked example: one afternoon in a Code session on Claude Desktop v2.42304.0

Priya runs Claude Desktop v2.42304.0 (2026-10-15) on a plan with usage limits, outside a third-party deployment. That release marked the environments, rail, nested sessions and pull request layout below as not yet available to third-party deployments.

She opens a local session in her repository folder and clicks "Save as environment" at the top, which records where the session started. An environment, new in that release, can be a folder, SSH host, cloud environment or Remote Control machine, and each folder carries a worktree and branch setting. Tomorrow she can pick it when starting a session.

Her session rail, the cards to the right of the conversation, is hidden, so she uses the Show session rail button at top right and right-clicks a card's header to choose which cards show. The ring under the message box reports her plan usage, so she reads context usage from the Context card.

Claude starts one task as a nested session, a separate session that appears under hers in the sidebar and reports back. The feature covers local and SSH sessions, and Settings > Claude Code holds her choice for what happens when she asks for an unrelated task.

Her pull request controls are no longer in a bar above the message box. She finds them in the rail's Changes card, where the open pull request's menu lists Auto-fix, Merge when ready and auto-archive options.

Before using "Continue in cloud", she pushes her Git LFS objects from a terminal. The release stopped repository Git hooks from running on that push, on the in-folder branch switch, and on the commit and stash around a branch switch.